**Q: We have an alert that counts error-status spans from Claude Code's OpenTelemetry output. Anything to watch for when we move to 2.1.346?**

Review that alert. In Claude Code 2.1.346, failed turns now have the status error, and Anthropic's changelog for the release specifically advises checking dashboards and alerts that count it. An alert tuned on earlier versions may be counting something different after the upgrade.

The release also put more information on OpenTelemetry spans: it added `error.type`, request settings and tool names. So there are two things to handle in your monitoring for 2.1.346, the new span data and the error status that failed turns now carry.